The financial-analysis plugin is the core vertical plugin of Claude for Financial Services, Anthropic's anthropics/financial-services repository, and the one to start with. It carries the shared modeling skills: comps (comparable company analysis), DCF valuation, LBO (leveraged buyout) models, 3-statement models, deck QC and Excel audit. It also holds all of the repository's data connectors. After it is in place, users add further vertical plugins for whichever workflows they need.